**Where do I hook one-time prep for Claude Code in a CI job?**

I was going to use `SessionStart`, but I don't want the prep running whenever someone opens a session.

**Answer:** `Setup` is the hook event built for one-time preparation in CI or scripts. Claude Code fires it in these cases:

- You start with `--init-only`.
- You start with `--init` or `--maintenance` in `-p` mode.

Note the condition on the second line: those two flags trigger `Setup` when combined with `-p`.

Your instinct about `SessionStart` is right, since it fires whenever a session begins and also when one resumes. Its counterpart, `SessionEnd`, fires when a session terminates, so that is the place for work tied to the close of a session.